A project coordinator has seen long technical efforts lose their thread: a design decision forgotten, a known weakness never written down, test results gone by the next step. She asks what record remains when an extension is built with the `vsql-extension-builder` skill from the VillageSQL Skills plugin, which serves VillageSQL (MySQL with extensions). Each phase of its 7-phase workflow produces tracked artifacts, that is, outputs kept as the work proceeds. The plugin's listing names four kinds: architecture docs, limitation logs, acceptance criteria and test output. Their stated purpose is that nothing is lost between steps, so the design, the known limits, the conditions for acceptance and the test results remain available as the work moves on.